**If Claude Opus 5 fumbles one tool call by typing it out as prose, is the damage limited to that turn?**

In an agentic loop it is not. With thinking disabled, Claude Opus 5 occasionally writes a tool call into its user-facing text and emits no structured `tool_use` block, the block that carries a real call. The turn completes normally, and the tool never runs. That leaked text then stays in the conversation history, so later turns are affected as well.

Tool-heavy workloads such as search see this most often. When a turn ended cleanly but a tool didn't execute, check whether thinking was off and read the visible text for the call. The primary mitigation is to keep thinking enabled and control token cost with a lower effort level.